The renewal for Priya's Claude Pro plan falls on Friday. She runs a small catering business, has a wedding menu to draft on Thursday night, and plans to stop the subscription on Friday morning over coffee.

That timing is too late. To avoid being charged for the next billing period of a Claude Pro, Max, or Ultra plan, the subscription must be cancelled at least 24 hours before the next billing date. Priya should cancel earlier in the week, on Monday or Tuesday for example, using the platform she signed up on. Doing so costs her nothing on Thursday night, because a cancellation takes effect only when the current billing period ends, and the paid plan stays usable until that point. The 24-hour rule applies to subscriptions bought on the web, Claude Desktop, Claude for iOS, and Claude for Android.